In his second week at a manufacturing company, an analyst is told to produce a supplier spending report. He suspects that a predecessor already built something similar in Alteryx, and he would like to check before starting from nothing.

The skill for this is `alteryx-asset-discovery`, one of three skills in the Alteryx plugin for Claude. Its listing says that it finds and verifies existing Alteryx assets and datasets before a solution is designed or built. It is meant for requests that depend on knowing what already exists, such as locating workflows, macros or data. The analyst's request is of that kind, since his plan for the report changes if a usable workflow or dataset is already in place. With the plugin added to Claude, he can ask for existing workflows, macros or data related to supplier spending, and design the report afterward.